**One install of our Claude Enterprise MCP tunnel prints nothing when I ask for its CA fingerprint during a leak check. Do I leave it off the list for the Owner?**

If that install has ever connected to this tunnel, add the old fingerprint from your records. The tunnel's proxy can use an old certificate authority (CA) that the fingerprint command doesn't print. Two cases call for the old fingerprint:

- A CA replacement failed or isn't finished, or a CA was lost, and a proxy, including one on an added host, might still serve the old server certificate.
- An install that has ever connected to the tunnel prints either nothing or a fingerprint that an Owner doesn't find under **Certificates**.

The Owner helps with this step.